**Q: I'd like the memory alarm in the riv2025 long-horizon coding agent demo to notify an SNS topic. Where do I change the stack?**

Edit `lib/claude-code-stack.ts`, which is where the AWS CDK stack in the archived anthropics/riv2025-long-horizon-coding-agent-demo repository is changed or extended. The workflow is to edit that file, run `cdk diff` to preview the changes, and run `cdk deploy` to apply them. The infrastructure README uses your exact case as its example of adding a resource. It creates an SNS topic for alerts and attaches it to `memoryAlarm` as an alarm action:

```typescript
const alertTopic = new sns.Topic(this, 'AlertTopic', {
  topicName: `${projectName}-${environment}-alerts`,
});

memoryAlarm.addAlarmAction(new cdk.aws_cloudwatch_actions.SnsAction(alertTopic));
```

The topic's name is built from the project name and the environment.